For a pilot, a desktop support technician dropped the company's token-fetching program into each employee's home folder. Before the wider rollout, she asks where it should really live.

Claude Desktop on 3P runs a managed MCP server's headers helper, the executable in `headersHelper` that prints request headers, under each user's operating-system account. For that reason the helper should be installed on every device in a folder that only administrators can change. Any script named in `headersHelperArgs`, the helper's argument list, needs the same treatment.

On Windows, she should use a folder under `C:\Program Files` and write out the full path, drive letter included. A variable such as `%ProgramFiles%` should not stand in for the path. Her `managedMcpServers` entry carries this line, with each backslash doubled for JSON:

```json
"headersHelper": "C:\\Program Files\\Corp\\corp-sso-token.exe"
```